Locking down a Claude apps gateway's listener with an address allow list doesn't break health monitoring. A probe from the container platform gets its answer even when its source address isn't on the list, so there is no need to add probe addresses to `access_control.allow_cidrs`. The exemption covers two paths: `/healthz`, used as the liveness probe, and `/readyz`, used as the readiness probe for each gateway replica.